**Q: I'm planning a biologic trial and was wondering what Anthropic's protocol skill will write about the product itself.**

Drug and biologic protocols get a Drug Background in the clinical-trial-protocol skill of Anthropic's healthcare plugin (repository anthropics/healthcare). It is subsection C of the protocol Background and has five parts:

1. Drug description: chemical, generic and trade names, drug class, molecular structure and formulation
2. Mechanism of action
3. Pharmacology
4. Nonclinical studies
5. Prior clinical experience

The mechanism of action part names the biological target, such as a receptor, enzyme or pathway. It says whether the drug acts as an agonist, antagonist or inhibitor and describes the downstream effects. It also links the mechanism to the disease pathophysiology described earlier in the Background.